**`details.content_unavailable_reason.type` in the Safety Cases API**

The field `details.content_unavailable_reason.type` explains why a message read (a Safety Cases API request to read a flagged message) returned no text. It has two values:

* `not_captured`: no copy was stored.
* `stored_copy_unavailable`: Anthropic can't return the stored copy.

In such a response, `details.content` is `null`, and `details.model` can be `null` too. Investigate the message with your own logs, where you record message IDs.